A podcast editing app builds episode transcripts in memory as a Node `Buffer`. To upload one to Claude Platform, the developer has been writing the bytes to disk only to have a file to hand over.

The `toFile` helper in the Anthropic TypeScript SDK removes that step. It is a named export of `@anthropic-ai/sdk`, you `await` it, and it wraps a `Buffer`, a `Uint8Array` or a stream in a form that `client.files.upload()` accepts:

```typescript
import fs from "node:fs";
import Anthropic, { toFile } from "@anthropic-ai/sdk";

const client = new Anthropic();

await client.files.upload({
  file: await toFile(Buffer.from("my bytes"), "file", { type: "text/plain" })
});

await client.files.upload({
  file: await toFile(fs.createReadStream("/path/to/file"), undefined, {
    type: "application/json"
  })
});
```

The data comes first and the options object with the content `type` comes third. Between them, the `Buffer` call passes the name `"file"`, while the stream call passes `undefined`.